Rafael's nightly job pulls his organization's recent events into an internal dashboard, but some are missing. His loop quits as soon as a batch comes back smaller than he asked for.

The job calls `GET /v1/compliance/activities` in Anthropic's Compliance API, which returns a paginated list. The response has four top-level fields, all optional: `data`, an array of activity objects; `first_id` and `last_id`, each a string or null; and `has_more`, a boolean that defaults to `false`.

The length of `data` is the wrong stop signal. A page can hold fewer activities than the requested `limit` while `has_more` is still `true`, so Rafael should keep paging until `has_more` is `false`. His parser should also accept a null or absent `first_id` or `last_id`, and treat a missing `has_more` as its default of `false`.